`promptfoo view` is the command for looking at evaluation results in "Promptfoo for evals: an introduction", the fifth lesson of Anthropic's prompt evaluations course in the anthropics/courses GitHub repository. It comes after the evaluation itself, which the lesson's README starts with `promptfoo eval`. The two commands run in this sequence:

```
promptfoo eval
promptfoo view
```

The first runs the evaluation, and the second shows the results of that run.